Single sign-on in Claude for Government is a tenant-level connection. The tenant is the agency's overall deployment, and the organizations beneath it (groups of users with shared seats and policies) all share the tenant's single sign-on connection. As a result, identity is configured once, and every organization in the tenant uses that same configuration.